**Q: I gave Claude Sonnet 5.6 a coding task and its time estimate didn't match what my team would need. How do I get a schedule for people?**

Tell it who is doing the work. When you hand Claude Sonnet 5.6 a task, its time estimates usually assume that the model will carry out the work itself. An estimate made on that assumption isn't a plan for your engineers.

If you need a timeline, ask for one explicitly and name the people or team responsible. For example: "Give me a timeline for this refactor. Two backend engineers on my team will do the work." When you migrate prompts from another model, add both pieces to any prompt whose output feeds a schedule.